Before reusing one reasoning configuration across several Claude models, a developer should check three things: what each model does with the chosen value, which display defaults apply, and which limits come with thinking. On the Claude API, the setting in question is the `thinking` field. If its value changes between a tool call and the tool result, the API serves that request with thinking off and returns no error.